**How to install and start Anthropic's Email Agent Demo**

These steps set up the Email Agent Demo, a sample email client powered by Claude and the Claude Code SDK, on your own computer. Run it only locally, because it is not intended for production.

**1. Check what you have.** Install the Bun runtime, or use Node.js 18+. Get an Anthropic API key from console.anthropic.com. Confirm that IMAP access is enabled on the email account you plan to connect.

**2. Fetch the code and its dependencies.**

```bash
git clone https://github.com/anthropics/sdk-demos.git
cd sdk-demos/email-agent
bun install
# or npm install
```

The demo is one folder inside the repository, so change into `sdk-demos/email-agent` before installing.

**3. Create the environment file.** An example file ships with the demo. Copy it to `.env`:

```bash
cp .env.example .env
```

**4. Fill in your credentials.** Open `.env` and enter your Anthropic API key along with your email settings. These values are saved in plain text, which is one reason the demo should stay on your personal machine.

**5. Launch the app.**

```bash
bun run dev
# or npm run dev
```

**6. Open the client.** Point your browser at `http://localhost:3000`.

Both Bun commands have an npm counterpart: `npm install` replaces `bun install`, and `npm run dev` replaces `bun run dev`. The clone, folder change and copy commands are identical in both setups.